Ramp's culture of experimentation is a large part of what empowers its engineers to find and break bottlenecks, according to CTO Rahul Sengottuvelu. On Office Hours with Boris Cherny, he described it as a culture in which building something that did not pan out is okay. He said all engineers have had free access to all the tools, and that Ramp does not really like to impose a token budget or a tool budget, or tell people to use one thing or another.